# Worked example: an afternoon of configuration in Claude for Government

An administrator sets up a new team and meets five changes from the December 2026 releases along the way.

She begins on the **Config** page, editing **Organization instructions**. As she types, the page shows which lines and words differ, and the same view appears in **Preview impact**. Release 2026.12.11.1 added it.

A meeting interrupts her and the session expires. The Admin Console's message offers **Sign in again**, which opens sign-in in a new tab, so the original page keeps her text. That behavior came in 2026.12.07.1, along with another: had a different account signed in on the same browser, her open Admin Console tabs would have reloaded.

Next she picks a seat tier from a long dropdown. Release 2026.12.16.1 gave long lists of seat tiers and directory groups a search box and placed the ones her organization uses first. To see tiers on which the organization holds no seats, she uses the switch below the list on the **Tiers** page.

In the tenant portal she opens **Identity and access** and tries a new colleague's address in **Preview routing**. A warning, added in 2026.12.11.1, says the address has no active synced user for provisioning rules to match.

Last come plugins. She edits a file after choosing it in the **Add plugins** dialog, and the dialog explains why it can't upload the changed file; it does the same for a dropped folder. It would also ask before an upload removed plugins. The **Plugins** card shows that her organization has its own settings for one tenant plugin, as it would for an own copy. These plugin changes date from 2026.12.07.1.